Nothing exists yet for a ferry operator's internal timetable-drafting agent, and its developer wants the safeguards and the company's storage in place from the very first request.

On Claude Platform, an Organization Admin can create the workspace with Enterprise Frontier Safeguards (EFS), which is in beta, already chosen. On the Workspaces page of the Claude Console (`https://platform.claude.com/settings/workspaces`), the admin selects three things:

1. **Enterprise Frontier Safeguards**.
2. The storage. The Console can't create an EFS workspace without a bucket under **Sealed Safety Data storage**, where encrypted prompts, responses, and model reasoning go.
3. The company's own key, if it uses one.

A bucket that can't be selected may not have passed **Test setup**, so check that first. Contact the Anthropic account team if that doesn't help or the Console doesn't finish creating the workspace. Send only test requests at first, because the bucket selection may not have taken effect yet.